Can a Mythos or Fable model analyze data by running code in a sandbox? Seven of them can: `claude-mythos-preview`, `claude-mythos-5`, `claude-mythos-5-1`, `claude-mythos-5-2`, `claude-fable-5`, `claude-fable-5-1` and `claude-fable-5-2`. The feature they use for it is Claude Platform's code execution tool. Check the platform when the model is Claude Mythos Preview, because its support for the tool is on Microsoft Foundry and the Claude API.